**Q: What's the smallest boundary I can actually rely on for isolation when self-hosting Claude Managed Agents?**

The whole deployment. In self-hosted Claude Managed Agents, where you run the server, its database, and the sandboxes yourself, a deployment is built to serve exactly one tenant at exactly one trust level. Anything finer than that, such as two environments on the same server, won't hold trust levels apart. A second tenant therefore means a second deployment, and so does a second trust level for the same tenant. Size your architecture by counting the combinations of tenant and trust level that you need, since each combination takes one deployment.